**What's the API timeout for local sessions in the Claude Desktop Code tab, and how do I raise it?**

Desktop gives every local session `API_TIMEOUT_MS` with the value `900000`, which works out to 15 minutes. Because Desktop sets this variable itself, its value can replace one you add to a saved environment or the local environment editor, and Claude Code ignores a value from a settings file in a local session.

To get a longer timeout, move to the terminal. Install the Claude Code CLI, set `API_TIMEOUT_MS` in your shell, and run `claude`:

```bash
export API_TIMEOUT_MS=1800000
claude
```